**Why a plugin fails with `has conflicting manifests`**

The load failure `Plugin <name> has conflicting manifests` in Claude Code results from three conditions occurring together. First, the plugin has its own manifest, `plugin.json`. Second, its marketplace entry declares at least one of six component fields: `commands`, `agents`, `skills`, `hooks`, `outputStyles`, or `themes`. Third, the entry's field that governs whether it may add components to a plugin with a manifest is turned off, written as `strict: false`.